**Get Eligibility List on Claude Platform on AWS**

Get Eligibility List, the beta endpoint that lets Anthropic-approved platforms read one eligibility list version, is reached on Claude Platform on AWS at the host `aws-external-anthropic.$AWS_REGION.api.aws`. The curl request is signed with `--aws-sigv4` and `--user`, and it sends `x-amz-security-token` and `anthropic-workspace-id` along with the version and beta headers.

```bash
curl https://aws-external-anthropic.$AWS_REGION.api.aws/v1/user_profiles/eligibility_lists/$ELIGIBILITY_LIST_ID \
    -H 'anthropic-version: 2026-10-21' \
    -H 'anthropic-beta: platform-efs-attestation-2026-11-05' \
    --aws-sigv4 "aws:amz:$AWS_REGION:aws-external-anthropic" \
    --user "$AWS_ACCESS_KEY_ID:$AWS_SECRET_ACCESS_KEY" \
    -H "x-amz-security-token: $AWS_SESSION_TOKEN" \
    -H "anthropic-workspace-id: $ANTHROPIC_AWS_WORKSPACE_ID"
```